Customer-managed encryption keys (CMEK) on Claude Platform and Claude Enterprise do not require the key to be in the United States. Anthropic runs all encryption operations for those two products in US regions, so a key held in a non-US region works but adds latency. The CMEK setup page for each key management service (KMS) names the regions with the lowest latency.